The Stripe Model Context Protocol (MCP) server defines a set of tools for AI agents. According to Stripe's listing in the Claude marketplace, agents can use these tools for two things: interacting with the Stripe API and searching Stripe's knowledge base. The knowledge base that agents can search includes Stripe's documentation and its support articles.